# Predict the outcome: reusing earlier work on Claude Opus 5.6

Each scenario asks whether something from an earlier request can be reused on Claude Opus 5.6 through the Claude API. Thinking blocks are the parts of a conversation that hold a model's reasoning.

**A. A triage step on Claude Haiku 5.5 escalates a conversation to Claude Opus 5.6.**
The reasoning carries over. Claude Haiku 5.5, Claude Sonnet 5.6, Claude Opus 5.5 and earlier models in those classes all qualify.

**B. The conversation came from a Claude Mythos model other than Claude Mythos 5.2.**
The reasoning stays behind. Within the Claude Fable and Claude Mythos lines, Claude Fable 5.2 and Claude Mythos 5.2 are the only models whose reasoning Claude Opus 5.6 picks up. Send the full history anyway, since the API drops blocks the model can't read and doesn't bill for them.

**C. A Claude Opus 5.6 conversation stored by your staging organization is replayed through your unlinked production organization.**
The API drops its thinking blocks. They function only in the producing account, meaning the organization on the Claude API, or in a linked one. Replay through staging, or ask your account team about linking your organizations.

**D. The same replay, after the two organizations are linked.**
The blocks work.

**E. A 700-token prompt that was too short to cache on Claude Sonnet 5.**
It can now be cached with no code change. The minimum cacheable prompt is 512 tokens on Claude Opus 5.6, against 1,024 on Claude Sonnet 5. The minimum also drops for code arriving from Claude Opus 4.8, 4.7, 4.6, 4.5 or 4.1.

**F. A 400-token prompt.**
It falls under the 512-token minimum of Claude Opus 5.6 and is too short to cache.